A key that can change roles in Claude Enterprise may still be unable to make someone `managed`. That role has an extra requirement, and it is the same whether the assignment happens on an invite or through a role change. The Enterprise Admin API key has to hold the group write scope together with the member write scope, namely `write:rbac_groups` plus `write:members`.